Picking the right checklist for Claude Opus 5.6 begins with two questions: which product does the code use, and which model does it run today? An agent on Claude Managed Agents has its own steps for changing models. Messages API code uses the checklist that matches its current model. If that model is a Sonnet before Claude Sonnet 5, the Claude Sonnet migration guide comes first; if it is an Opus before Claude Opus 4.1, the entry to select is Claude Opus 4.1.